**Comparison: the shared company profile and the clinic's own CLAUDE.md**

Setting up the legal-clinic plugin from Anthropic's claude-for-legal repository involves two files with different scopes. The plugin's cold-start-interview skill, the supervising professor's one-time setup, deals with both.

| | Shared company profile | Clinic context file |
|---|---|---|
| Path | `~/.claude/plugins/config/claude-for-legal/company-profile.md` | `~/.claude/plugins/config/claude-for-legal/legal-clinic/CLAUDE.md` |
| Read by | The other legal plugins as well | Every other legal-clinic skill and every student who runs `/ramp` |
| Purpose | Avoids asking the company questions again | Gives everyone one understanding of how this clinic operates |

The shared profile holds nine kinds of answer: practice setting, company name, industry, what the company sells, size, jurisdictions, regulators, risk appetite and escalation names. When the file exists, the skill tells Claude to read it, show a one-line confirmation and, once the user confirms, skip the company questions. When the file is missing, Claude asks those questions and saves the answers using the template at `references/company-profile-template.md` in the plugin root.

Plugin-specific questions stay with each plugin. Playbook positions, review framework, house style and supervision model are the examples the skill names. For a clinic, supervision is the interview's key decision: the professor selects a formal review queue, configurable flags or lighter-touch supervision. The clinic's CLAUDE.md also includes two named sections, `## Who's using this` and `## Available integrations`.